**Q:** Resuming over SSH in Claude Desktop says Claude Code on my server "had no working credentials". Fix?

**A:** Sign in again on the host, then go back to Claude Desktop and select **Try again**. The full message is `Claude Code on <host> had no working credentials`, with the remote machine's name in place of `<host>`, and the sign-in to repeat is the one on that machine. If your host starts Claude Code through a launcher, for example, that can mean the company sign-in behind the launcher's credential. Do the sign-in first and the retry second.